**I assumed `build` in the Anthropic Rust SDK only assembles configuration in memory. Can it block?**

It can. The builder's `build` method reads credential profiles with blocking I/O, so the call waits until the read finishes.

Profiles come up during the credential search, which runs when `ANTHROPIC_API_KEY` and `ANTHROPIC_AUTH_TOKEN` are both unset. Two of its three steps involve a profile: the first is the profile named by `ANTHROPIC_PROFILE`, and the last is the active profile. A workload identity sits between them. The search is skipped when a credential is set on the builder, or when an `authorization`, `api-key` or `x-api-key` header is set with `default_header` or in `ANTHROPIC_CUSTOM_HEADERS`.